Suppose a long Claude API conversation has grown until its input and `max_tokens` together add up to more than the context window. The request is accepted anyway. Token counting would have shown the conversation's size before sending. Should the model's output run all the way to the window's limit, generation ends there, and the response reports a `stop_reason` of `model_context_window_exceeded`.